`BetaResponseTool` is the custom tool definition, as sent, inside a `tool_definition` of a Claude API `compaction` block (compact-2026-09-04 beta). It has `name` and `input_schema`, a JSON schema with `type: "object"` and optional `properties` and `required` that defines the shape of the `input` the model produces. Optional fields are `type` ("custom" or null), `description`, `allowed_callers`, `defer_loading`, `eager_input_streaming`, `input_examples` and `strict`. `allowed_callers` accepts `direct`, `code_execution_20250825`, `code_execution_20260120` and `code_execution_20260521`.

```json
{
  "type": "custom",
  "name": "get_weather",
  "input_schema": {
    "type": "object",
    "properties": {"city": {"type": "string"}},
    "required": ["city"]
  },
  "allowed_callers": ["direct"]
}
```